Volunteers building a genealogy research assistant want a collapsible tree view of each trace. Their first version guesses at nesting by attaching every record search to the nearest model request, and the tree comes out tangled.

No guessing is needed, because the trace defines the parent. In a Claude Managed Agents session with async tools (beta, header `managed-agents-2026-04-01`), the OpenTelemetry span of a call that the API runs is a child of the turn span in which the call runs. The tree view should put turn spans on the upper level and hang those call spans beneath them.

Matching by time misleads here, since a call's span can overlap model requests. A script can't serve as a tree node either, because it has no span. The upper level may also hold several turn spans for one turn, when that turn goes idle at `requires_action`.